Ten minutes after Claude's latest turn, a `claude -p` run, which is Claude Code in non-interactive mode, by default halts the background work that Claude started, and whatever partial results that work had produced are thrown away. Two situations can let work outlast the ten minutes: a self-paced `/loop` wakeup is still pending, or the main conversation has a background command running. For a different limit, give a number of milliseconds, or `0` for no limit at all, to the environment variable `CLAUDE_CODE_PRINT_BG_WAIT_CEILING_MS`.